**The analyst's system prompt in the Chat SDK × Managed Agents quickstart**

The system prompt of the research analyst in Anthropic's Chat SDK × Managed Agents quickstart forbids three kinds of formatting: headings, tables and code fences. This is a choice about style and not a technical limit, since those elements would not break. The output appears in a chat bubble, and the quickstart intends the analyst to "read like a colleague texting, not a report generator."